# Worked example: one import script, three kinds of input

A Node.js script gathers material for Claude from a website, from disk and from memory, and uploads each piece with `client.files.upload()` in the Anthropic TypeScript SDK.

```typescript
import fs from "node:fs";
import Anthropic, { toFile } from "@anthropic-ai/sdk";

const client = new Anthropic();

// A. Remote
await client.files.upload({
  file: await fetch("https://somesite/file")
});

// B. On disk
await client.files.upload({
  file: await toFile(fs.createReadStream("/path/to/file"), undefined, {
    type: "application/json"
  })
});

// C. Produced at run time
await client.files.upload({
  file: await toFile(Buffer.from("my bytes"), "file", { type: "text/plain" })
});
```

**Upload A** hands over the `Response` from the built-in `fetch` unchanged. The SDK reuses the content type that the response already has, so the script specifies none.

**Upload B** reads a JSON file. An `fs.ReadStream` is an accepted value for `file` without any wrapper, but a stream has no type, and the SDK labels untyped uploads `application/octet-stream`. Wrapping the stream in `toFile`, a helper exported by the package, lets the script declare `application/json` in the third argument. The second argument, the file name, is left `undefined` here.

**Upload C** starts from raw bytes. `toFile` receives the data, a name and a `type`. A `Uint8Array` goes in the same position as the `Buffer`, as in `toFile(new Uint8Array([0, 1, 2]), "file", { type: "text/plain" })`.

Where the web `File` API is available, upload C has an alternative that needs no helper: `new File(["my bytes"], "file.txt", { type: "text/plain" })`. As with a `Response`, the SDK sends the type that the `File` carries.